**A colleague told me the version header is mandatory when I fetch a Workspace member with the Claude API. Is that right, and what value goes in it?**

For the Claude API's Get Workspace Member endpoint, which retrieves one user's membership in one Workspace, the `anthropic-version` header is an optional string, so it isn't listed as mandatory. Anthropic's example request does include it, with the value `2026-10-21`. If you choose to send it, the call looks like this:

```bash
curl https://api.anthropic.com/v1/organizations/workspaces/$WORKSPACE_ID/members/$USER_ID \
    -H 'anthropic-version: 2026-10-21' \
    -H "Authorization: Bearer $ANTHROPIC_API_KEY"
```

Here `$WORKSPACE_ID` and `$USER_ID` are shell variables holding the Workspace's ID and the User's ID.